**Q: How is text entered on a page with the Claude beta browser toolset? Where does it end up?**

The `type` action handles it. In the browser toolset of the Claude beta Messages API, `type` types a literal string at the current focus, so the text goes to whatever has focus at that moment. Its input, `BetaBrowserTypeInput`, has two fields: `text`, the string to type, and an optional `tab_id` that picks the tab to act on and defaults to the active tab when omitted. There is no `target` field. Pressing keys or key chords such as "ctrl+a" belongs to the separate `key` action. A `type` input looks like this:

```json
{ "text": "quarterly report" }
```